**Keys labeled MDM only**

**MDM only** (MDM stands for mobile device management) is a label that the configuration reference of Claude Desktop on third-party (3P) puts on some keys. The app ignores a key with this label when it appears in a bootstrap response, the configuration returned by the bootstrap server that a device points to. Such keys have to be set on the device instead, either in the profile or in the local file.